An e-commerce engineer is estimating the monthly cost of generating descriptions for a large product catalog with Claude Sonnet 5.6. His spreadsheet has two numbers: $2 per million input tokens and $10 per million output tokens. He wonders whether those tell the whole story before he sends the figure to finance.

Those are base token prices, and Claude Platform pricing has more parts. It also includes batch discounts and prompt caching rates. Anthropic lists them in its complete pricing documentation at https://platform.claude.com/docs/en/about-claude/pricing.

He should open that page and look up the batch and caching entries that apply to Claude Sonnet 5.6 (`claude-sonnet-5-6`). The price of a cache read differs by model, so a figure copied from another model's entry may be wrong for his estimate. Prices appear per MTok, which means per million tokens.